Search hits have to be typed correctly for Claude to cite them after a tool call in the Messages API. In the Anthropic Python SDK, the handler turns each hit into an object with a source, a title, text content and citations enabled, and returns them as a list. That object is `SearchResultBlockParam`, imported from `anthropic.types` along with `TextBlockParam`, `ToolResultBlockParam` and `MessageParam`.

```python
def search_knowledge_base(query):
    return [
        SearchResultBlockParam(
            type="search_result",
            source="kb://article-1234",
            title="Product Configuration Guide",
            content=[TextBlockParam(type="text", text="The default timeout is 30 seconds.")],
            citations={"enabled": True},
        )
    ]
```

The returned list is set as `content` on `ToolResultBlockParam(type="tool_result", tool_use_id=tool_use.id, ...)`, where `tool_use` is Claude's tool call block.